**Keeping 130 contracts accurate**

Lifecycle workflows for 130 contracts need regular reporting and data prep to stay accurate, and at one monday.com customer that upkeep was once a tedious, manual job. Claude now automates it, according to Anthropic's August 20, 2026 article about monday.com's agent-first platform. The customer is Cooke, the family seafood business founded in New Brunswick in 1985.